Three environments back an event-ticketing company's refund agent on self-hosted Claude Managed Agents, and only two had been switched to the Agent Sandbox `v1beta1` API when the GKE cluster reached 1.37.2-gke.1325000. Now `kubectl api-versions | grep agents.x-k8s.io` lists `v1beta1` alone, and the team wonders whether everything must be reinstalled.

It doesn't. The environment whose install still uses `v1alpha1` gets its sandbox chart reinstalled. The other two need only step 6 of the move, which updates owner references so that deleted sandboxes don't leave volumes and Secrets behind. Run it in each environment's namespace:

```bash
for object in $(kubectl -n cma get pvc,secrets,pods,services -o jsonpath='{range .items[?(@.metadata.ownerReferences[0].apiVersion=="agents.x-k8s.io/v1alpha1")]}{.kind}/{.metadata.name} {end}'); do
  kubectl -n cma patch "$object" --type=json -p '[{"op":"replace","path":"/metadata/ownerReferences/0/apiVersion","value":"agents.x-k8s.io/v1beta1"}]'
done
```

Afterward, confirm that a new session and an older one can each run a command.